A freight company's lead developer keeps every library up to date and has had the core routing software reviewed by colleagues for years. She wonders whether anything is left to look for.

Anthropic's guidance "Preparing your security program for AI-accelerated offense" says there is. Anthropic published it the same week it announced Project Glasswing, its effort to put the cybersecurity capabilities of Claude Mythos Preview to defensive use. Patching addresses known vulnerabilities in software an organization depends on, but the organization's own codebase contains unknown ones. According to Anthropic, most long-running production code has been reviewed by humans many times but never examined by a frontier model, and that kind of analysis tends to surface new, previously overlooked issues.

Her next step is to scan the company's own code proactively with a model, so that vulnerabilities within reach of modern LLMs are identified before attackers discover them.